**Fallback candidates can run out in an async conversation**

Suppose an agent has a test run pending and the model refuses the next request. Server-side fallback then considers only models that can handle async tools, because the request includes the wait tool, a `"running"` result, or a result delivered late. When none of the remaining models covers that refusal's category, your application receives the refusal itself, so it needs a path for handling one. This is how the Claude Messages API treats `fallbacks: "default"`, which skips models without async tool support instead of rejecting the request.